In a robotics lab, an agent on Claude Opus 5.6 tunes motor configuration files while students keep editing the same folder by hand. The host program watches the folder, so it knows when the agent's picture is out of date. So far it has reported this by faking a student message.

Such observations fit a mid-conversation system message in the Messages API. Appending a `role: "system"` entry to `messages` presents the change as an operator-level fact, coming from the application rather than the end user, and leaves the cached prefix intact:

```json
{"role": "system", "content": "motors.yaml changed on disk since you last read it."}
```

The same channel carries other state that the program detects: a student toggling the auto-approve setting, a change in which tools are available, or the remaining token budget dropping below a threshold. With Managed Agents, the counterpart is a `system.message` event.